`roles/aiplatform.user` is the wrong role to grant the Google Cloud identity of Claude Code's self-hosted Agent Proxy for model calls, because it can also run training jobs. When sessions make model calls with tokens that the proxy creates as its own service account, grant a custom role that has `aiplatform.endpoints.predict` instead. The rule holds for model calls in any project.